New results join the previous `user` message whenever no stored response from Claude separates them, in Anthropic's Python loop for async tools on the Claude Messages API. An empty response, which isn't saved, creates this situation. Old and new blocks are merged per call, so a build's final outcome overwrites its earlier `"status": "running"` block:

```python
last_results[result["tool_use_id"]] = result
```

Overwriting suits that case, a final result after a first running one, but an application that sends progress updates can't reuse the rule unchanged. The loop pops the old message and appends the merged one in its `add_results` helper.